**I merged the autofix pull request, but the issue is still open in Sentry. So merging alone doesn't resolve it?**

Correct. According to the Sentry autofix quickstart for Claude Managed Agents, Sentry resolves an issue on the next release that contains the fixing commit, and the merge itself does not trigger it. A pull request that says `Fixes SHOP-1A` can therefore be merged while `SHOP-1A` stays open. You have two ways to finish the job: create a Sentry release with commits associated, or resolve the issue by hand.